The owner of a candle shop asks Claude to add a competitor, and Claude finds the competitor's Facebook page through a web search. Nothing yet shows that it is the right company. In the QuickDesign CLI (`@quickdesign/cli`), the backend (the BFF) behind `quickdesign spy add` does not validate that a Facebook page belongs to the brand the user wanted, so a page found by web search may be wrong.

For that reason the QuickDesign skill tells Claude to show the result before continuing:

```
✓ Registered "<page name>" (id=<uuid>, slug=<slug>, category=<llm-pick>)
   First ads:
   - "<ad 1 title>"
   - "<ad 2 title>"
```

If the page name or the first ads obviously don't match, Claude should flag it immediately. There is no `spy remove` command yet, so a wrong entry in the Spy Brands library needs manual cleanup, and the owner should know right away.